**Practice problem with solution: naming fallback models in C#**

*Background.* A server-side refusal fallback lets a different Claude model serve a declined request. It is a beta feature, and its array form lets the developer name the fallback model.

*Problem.* Four developers using the Anthropic C# SDK on the Claude API describe their requests. Find the fault in each, if there is one.

1. A `claude-sonnet-5-5` request names `claude-opus-4-8` in the array.
2. A `claude-sonnet-5-6` request names `claude-sonnet-5-5`.
3. A request assigns `Fallbacks = [new("claude-opus-4-8")]`.
4. A request sets `Fallbacks` correctly and sends no `Betas` value.

*Solution.*

1. Faulty. The single model that a `claude-sonnet-5-5` array may name is `claude-sonnet-5`. This model has a second limit: when its request sends `between_tools`, the SDK's `BetaRefusalFallbackHandler`, the fallback mechanism set on the client, is unavailable to it.
2. Correct. With `claude-sonnet-5-6` there are two permitted names, `claude-sonnet-5-5` and `claude-sonnet-5`, and no others.
3. Faulty. A bare `[...]` fails to compile when assigned to `Fallbacks` on the request. The list has to sit inside `new(...)`:

```csharp
Fallbacks = new([new("claude-opus-4-8")]),
```

4. Faulty. `Fallbacks` belongs on the beta messages call, `client.Beta.Messages`, and travels with `Betas = ["server-side-fallback-2026-07-01"]`. The array form and the `"default"` form share that one beta.

The first developer's corrected properties look like this:

```csharp
Model = "claude-sonnet-5-5",
Fallbacks = new([new("claude-sonnet-5")]),
Betas = ["server-side-fallback-2026-07-01"],
```

*Scope of the answers.* They assume the Claude API or Claude Models on Google Cloud (Anthropic managed), the only two places for which server-side fallbacks are documented.